`/bug-hunt` is one of five commands in RPG Maker Helper, a read-only Claude marketplace plugin by oasis-b for RPG Maker MV and MZ projects. The command does two things: it finds bugs in the RPG Maker project, and it explains how to fix each one in the editor.

```
/bug-hunt
```